**The join key for project names**

`project_id`, returned by Get Chat Project Usage and Get Project Usage in the Claude Enterprise Analytics API, is the field to match against `claude_project_id` in each row of a Usage and Cost Analytics API report. The matching entry's `project_name` gives the claude.ai project's name. Either endpoint can leave a project without a name, so a match doesn't guarantee one. Reports grouped by project are in beta for Claude Enterprise organizations with access to project tags.